`totalCogs` is the QuickBooks figure for cost of goods sold (COGS), and it may be empty even when a business has costs. The QuickBooks report traps file in Anthropic's Small Business plugin explains that costs booked to an operating expense account never reach it, so gross margin reads 100%. When `totalCogs` is 0 and expenses are not, skills are told to say that the books have no cost-of-goods split rather than report a 100% margin.